**Redacting a memory version from the shell with an Anthropic API key**

No JSON payload is needed to redact a memory version (a single recorded change to a memory) on the Claude API, since the URL already names the memory store and the version. An empty POST carrying a zero content length, the version header, the beta header and a bearer token taken from `$ANTHROPIC_API_KEY` does the job:

```bash
curl https://api.anthropic.com/v1/memory_stores/$MEMORY_STORE_ID/memory_versions/$MEMORY_VERSION_ID/redact \
    -X POST \
    -H 'Content-Length: 0' \
    -H 'anthropic-version: 2026-10-21' \
    -H 'anthropic-beta: agent-memory-2026-07-22' \
    -H "Authorization: Bearer $ANTHROPIC_API_KEY"
```

The command invokes the beta endpoint Redact a Memory Version.